The manager of a security operations team watches her analysts wear down under a stream of warnings, and she wants to know what difference automation has made elsewhere. Anthropic's case study on Panther, a cloud security monitoring platform, reports two numbers. Panther's automated triage, powered by Claude in Amazon Bedrock, reduces alert fatigue by up to 70%. Triage here means sorting alerts to decide which ones matter, and alert fatigue is the wearing-down she sees in her team. The case study also reports up to 60% faster alert triage and response times, which it lists among the benefits of Bedrock's single-tenant deployment model. Both figures come from the Panther case study and are stated in its body as upper bounds ("up to"), so she should read them as ceilings when she compares tools.